A `set_model` request is refused when a hook answers `"ask"`, because no confirmation prompt is shown for it. Only the `/model` command in an interactive session displays that prompt, and all other surfaces handle `"ask"` as a refusal. The two remaining answers are `"allow"`, which carries out the change of model, and `"deny"`, which cancels it. In the TypeScript Agent SDK these values go in `permissionDecision` of a `PreModelSwitch` hook's `hookSpecificOutput`, optionally with `permissionDecisionReason`.

```typescript
{
  hookEventName: "PreModelSwitch";
  permissionDecision?: "allow" | "deny" | "ask";
  permissionDecisionReason?: string;
}
```